# How to compare legacy and modern logging locally with the MCP Inspector

The MCP Inspector repository includes **composable test servers**, each started from a JSON config, that reproduce how a feature behaves in each protocol era. Legacy means Model Context Protocol before the 2026-07-28 revision, and modern means as of it.

**1. Clone and build.**

```bash
git clone https://github.com/modelcontextprotocol/inspector
cd inspector && npm install && npm run build
cd clients/web && npm run test-servers:build && cd ../..
```

**2. Start the legacy logging server from the repo root.**

```bash
node test-servers/build/server-composable.js --config test-servers/configs/logging-legacy-http.json
```

**3. Copy the URL printed on stderr.** When the config's port is already taken, the server binds the next free one, so the printed URL is the one to trust. Add it as a server in the Inspector with Protocol Era set to `legacy`.

**4. Set a session level.** In the **Logs** tab, pick a level in **Set Active Level** and click **Set**. The client sends `logging/setLevel` once, and for the rest of the session the server emits `notifications/message` at or above that level. Call the `send_notification` tool to see a log arrive.

**5. Start the modern server.**

```bash
node test-servers/build/server-composable.js --config test-servers/configs/logging-modern-http.json
```

Add the URL that it prints, this time with Protocol Era set to `modern`.

**6. Set a per-request level.** The Logs tab now offers **Log Level per Request**. Each request sent after you choose a level carries that level, which you can confirm in the request body on the **Network** tab.

**7. Switch the control to Off and repeat the tool call.** The `logLevel` key is left out of the request and no logs appear. That silence is the correct result.